While trimming a Compose file for a food-truck fleet's ingredient-ordering agent, a developer removed two settings that looked unnecessary. Now each tool call returns HTTP 500, and one container logs `No ingress rules were defined`.

That container is cloudflared, the service in an MCP tunnel stack that connects outbound to the tunnel edge. MCP tunnels on Claude Platform are in research preview. The log line, paired with the caller's HTTP 500, means cloudflared has no local target.

Restore both settings on the cloudflared service:

- the flag `--url http://localhost:8080`
- the service option `network_mode: "service:mcp-proxy"`

If cloudflared instead fails to connect at all, the common causes are different: a missing, expired or miscopied `TUNNEL_TOKEN`, or a firewall blocking outbound TCP/UDP on port 7844 to the tunnel edge.